A city transit app's developer has been uploading source files one by one so that an agent can update route parsing code. The whole project already lives on GitHub, and he would like the agent to see it as a folder.

Claude Managed Agents can mount a GitHub repository as a session resource, meaning an item attached to a session through the `resources` array. In the Ruby SDK's beta call:

```ruby
session = client.beta.sessions.create(
  agent: agent.id,
  environment_id: environment.id,
  async_tools: {type: "enabled"},
  resources: [
    {
      type: "github_repository",
      url: "https://github.com/org/repo",
      mount_path: "/workspace/repo",
      authorization_token: "ghp_your_github_token"
    }
  ]
)
```

The entry has four keys. `type` is `"github_repository"`, `url` points to the repository, `mount_path` sets where it appears in the session, and `authorization_token` is a GitHub token. The agent must already exist before the session is created.